An office manager named Leila chose **Allow** when she asked Claude in Slack to list this week's meetings from her calendar. Similar lists had posted straight away before, but this one, which included a candidate interview, was held for her review.

Before a result from a personal connector (a tool on a member's own claude.ai account) posts directly, Claude Tag checks it for private or sensitive content and holds whatever the check flags. It looks for content such as:

- Credentials and secret keys
- Personal identifiers
- Compensation, HR and performance records
- Personnel changes, including layoffs, offboarding, hiring and candidates
- Customer, deal and other commercial information
- Privileged legal material
- Company strategy, unannounced plans and in-flight projects
- Protected-class information
- Medical and health information
- Security incidents

Candidates fall under personnel changes. The check is a screen, not a guarantee.